How much score does a faster Claude agent give up? In one Anthropic measurement the price was 4.1 points of average score, in exchange for a median research task that finished in 47% less time and cost 60% less. The setup was one Claude Opus 5.5 agent at `medium` effort on the DRACO benchmark. Two changes produced the result: a message telling the agent that time matters, and the elapsed time displayed on each request. Check your own tasks to see whether that trade is acceptable for them.